A graduate student has two kinds of reading: recent journal articles exported straight from software, and older chapters that were scanned from paper. She wants clean text from the first kind and some way for Claude to see the second.

PDF Tools, a Claude marketplace plugin, treats the two differently. For born-digital pages, meaning pages created electronically and not scanned, it converts supported page ranges to deterministic Markdown with explicit coverage gaps. The tool is `convert_pdf_to_markdown`, and the gaps mark what the conversion did not cover. The conversion applies to supported born-digital ranges only.

For scanned or image-heavy documents, PDF Tools renders full pages or bounded regions to PNG images for host or model vision. Her scanned chapters therefore reach Claude as pictures to look at, not as recognized text.